Mei is adding a sandboxing library to a Node application whose other packages already pull in version 4 of `zod`, and she wonders whether the two will clash. The library is Anthropic Sandbox Runtime (srt), published as `@anthropic-ai/sandbox-runtime` and usable as both a CLI tool and a library. Its dependency range for `zod` is `^3.25.0`, and it imports the path `zod/v3` rather than the bare package name.

That import path exists from zod 3.25 on, the version at which the range begins. The README gives the purpose: by importing `zod/v3`, srt keeps the v3 API where a dependency tree resolves `zod` to version 4. That is the situation in Mei's application.